**Troubleshooting: a Managed Agents agent starts from zero despite having a memory store**

*What you see.* A Claude Managed Agents agent repeats a mistake it already made last week, or asks again for project conventions, although you created a memory store (beta) for it.

Work through these checks in order.

**Was the store attached?** Creating a store does not connect it to anything. Sessions open with a fresh context by default and lose their built-up state at the end, so information crosses sessions through an attached store. Pass the `memstore_...` value returned as `id` at creation (`ID` in C# and Go) when you create the session.

**Is the agent toolset enabled?** An attached store appears as a directory in the session's sandbox, and the agent handles it with its regular file tools. The agent toolset is required for that, and it is enabled during agent creation. Amazon Bedrock is different: there, service-run memory tools take the place of a mounted directory.

**Does the description say what is inside?** The location is already handled, since a note describing each mount goes into the system prompt automatically. The contents are explained by the `description`, which is handed to the agent. A specific one, in the Python SDK:

```python
store = client.beta.memory_stores.create(
    name="Build Lessons",
    description="Project conventions and past build mistakes to avoid.",
)
```

**Is the environment self-hosted?** On Claude Platform on AWS and on Claude Models on Google Cloud (Anthropic managed), sessions in self-hosted environments cannot use memory stores. Where self-hosted memory is supported, do not expect a live mount. Your environment worker downloads each attached store before the agent's tools run and keeps that local copy in sync with the store.